**Q: I handle regulatory work for several clients, and a colleague told me Claude's Regulatory Legal plugin can only deal with one engagement. Is that so?**

Your colleague is mistaken. The Regulatory Legal plugin includes a skill named `matter-workspace`, and it is meant for users working across multiple clients or matters. The skill manages matter workspaces, and its marketplace description lists five operations: create, list, switch, close, or detach the active matter (practice-level). In your case, you could create a workspace for each client's matter, list the ones you have, switch the active matter as you move between engagements, and close a matter when you choose to.